# Which Compliance API call answers which question about a Claude-generated file?

A generated file is one that the assistant created via tool use in a chat. Three calls in the Claude Compliance API deal with such files, and the right one depends on what you hold and what you need.

**You have a chat id and need file ids.** Call `GET /v1/compliance/apps/chats/{claude_chat_id}/messages` and read `chat_messages[].generated_files[].id`. The strings found there, `claude_gen_file_abc123` for example, are the values for the `claude_gen_file_id` path parameter of the metadata call.

**You have a file id and need a description of the file.** Call `GET /v1/compliance/apps/chats/generated-files/{claude_gen_file_id}`, which returns metadata.

**You have a file id and want to know its chat.** Make the same metadata call and read `claude_chat_id`. Two limits apply. A file that several chats use reports one of those chats, so the value is not a full list. A file with no recorded chat reports null.

**You need the file itself.** Use the `/content` endpoint, the sibling of the metadata endpoint, which serves the bytes.

**You need a hash.** Choose according to what the hash should describe:

- For the exact bytes that a download delivered, use the `Content-MD5` header set by `/content`. Its value is base64, per RFC 1864.
- For the stored file, without downloading it, use the `md5` field of the metadata response. Its value is lowercase hex, and it is null when no stored hash is available.